**One Path, Two Operations: Creating and Listing Tunnel Certificates in the Claude API**

The Claude API reference has a group of beta organization endpoints called Tunnel Certificates, filed under MCP tunnels. The group contains four operations: create, list, get and archive. Each of the four is marked deprecated.

Two of these operations share the same URL path and differ only in their HTTP method. That shared path names an individual tunnel through the `{tunnel_id}` placeholder and ends in `certificates`, with no certificate identifier after it.

| | Create Tunnel Certificate | List Tunnel Certificates |
|---|---|---|
| HTTP method | POST | GET |
| Path | `/v1/organizations/tunnels/{tunnel_id}/certificates` | `/v1/organizations/tunnels/{tunnel_id}/certificates` |
| Placeholder in the path | `{tunnel_id}` | `{tunnel_id}` |
| Status | Deprecated | Deprecated |

Because the paths are identical, the URL alone does not reveal which operation a request calls. A POST to `/v1/organizations/tunnels/{tunnel_id}/certificates` is Create Tunnel Certificate, while a GET to that address is List Tunnel Certificates.

Their status is also the same. Neither operation is exempt from the deprecation, which extends to the other two members of the Tunnel Certificates group, get and archive, as well.